**How is AI Fluency for students laid out? I'd like to plan my study sessions around it.**

This Claude Academy course has three sections, and each one contains 2 lessons:

1. **Introduction and AI Fluency Framework** summarizes Delegation, Description, Discernment, and Diligence (the four Ds) as they apply to student contexts.
2. **AI Fluency Framework applications for students** applies the 4D framework to learning and career planning.
3. **Conclusion & badge** is about developing personal commitments for responsible AI collaboration and maintaining agency.

For your planning, the whole course is listed at 3 hours and includes 1 quiz.